**Q: I need to change just one setting on an external key config. I assume I have to resend every field, or the ones I leave out get wiped?**

No, you don't. The Update External Key endpoint in Anthropic's beta Organization API performs a partial update, and fields omitted from the request are left unchanged. You can send only the field you want to change, and the rest of the config stays as it was.

```
POST /v1/organizations/external_keys/{external_key_id}
```

The method for this update is `POST`, sent to the path that includes the config's ID. A `POST` to `/v1/organizations/external_keys` without an ID is a different endpoint, Create External Key, which makes a new config.